# On-call runbook: the idle-session alert fired

Use this runbook when a Claude Managed Agents (beta) session stops making progress while running without supervision.

**Why the alert exists.** Most tools on long runs use the `auto` permission policy, under which the server checks each call and allows it, denies it or pauses it for approval. Tools set to `always_ask` hold their calls for approval. A paused session waits indefinitely, so the idle alert is one of four controls to pair with `auto`. The others are limited networking, a key with narrow permissions and a budget.

1. **Look for a paused call.** If the session uses async tools, a call that awaits approval does not stop the agent's other work, so a pending approval can coexist with activity.
2. **Read what preceded it.** `auto` treats `user.message` text and the description in a `user.define_outcome` event as your instruction, and that includes end-user text the application relayed. It can also read earlier tool results, whose text can influence how the server evaluates a later call.
3. **Check whether the tool moves money.** Payments, withdrawals, transfers and payouts need a person's approval on every call, with the policy set to `always_ask`. If you find `auto` or `always_allow` on such a tool, change it. For a custom tool, confirm that the application runs nothing before approval.
4. **Answer the call or interrupt the session.** An unattended deployment needs a client that does one of these.

**Do not** silence the alert with a client that approves everything unseen, because that is equivalent to `always_allow`. Do not replace `always_ask` with `auto` on a tool that a person must review, since `auto` provides no human checkpoint.